Product descriptions for a furniture wholesaler are generated in bulk by a catalog service, which marks the job green as soon as submission succeeds. One morning every item comes back failed.

The job is a Claude API message batch, and its `anthropic-user-profile-id` header held a `uprof_` ID from a different organization. A user profile ID attributes requests to one end customer. Unless the workspace has a user profile attached, creating a batch checks only the ID's format. A well-formed ID that would fail the rest of the check still creates the batch, and each request in it then fails with an `errored` result that contains an `invalid_request_error`.

The service should judge success from the per-request results rather than from batch creation. Because a batch's header applies to every request in it, each batch should also hold only one end customer's requests.